**Quick one: signature and lifecycle of the Go session tool runner for Claude Managed Agents?**

`client.Beta.Sessions.Events.NewToolRunner` accepts a context, the session ID and an `anthropic.SessionToolRunnerOptions` value, in that order. It returns a runner, which executes allowed custom tool calls and sends their results. Release it with `defer runner.Close()` and drive it by ranging over `runner.All()`:

```go
runner := client.Beta.Sessions.Events.NewToolRunner(runCtx, session.ID, anthropic.SessionToolRunnerOptions{
    Tools:   []anthropic.BetaTool{runTests},
    MaxIdle: anthropic.Ptr(time.Duration(0)),
})
defer runner.Close()
for _, err := range runner.All() {
    if err != nil && !errors.Is(err, anthropic.ErrSessionTerminated) {
        panic(err)
    }
}
```

Here `runCtx` is a cancellable context shared with your own event loop, which must run alongside to send confirmations and show messages. Stay on the latest SDK, because an older runner can run a denied call.